**Briefing for an Interview Panel**

*Based on the interview guide reference in job-post-builder, a skill in Anthropic's small-business plugin.*

**Who covers what.** The guide includes an Interview Stage Map, a simple table that assigns an interviewer and a set of competencies to each stage. With it, panel members avoid repeating one another's questions and can later compare notes on different dimensions. The reference gives this example, in which HM is the hiring manager and IC is an individual contributor:

| Stage | Interviewer(s) | Competencies Assessed |
|---|---|---|
| Phone screen | Recruiter | Communication, baseline fit |
| Hiring manager interview | HM | Role-specific scope, leadership |
| Peer interview | Team member | Collaboration, working style |
| Skills/case interview | Senior IC | Technical depth, problem-solving |

**How to phrase questions.** Two of the reference's question writing tips concern what to avoid. Leading questions are one, and the reference illustrates them with "We value collaboration — how collaborative are you?" Bundled questions are the other: interviewers should ask one question at a time and not join two into one.

**What happens at the debrief.** The Debrief Guide sets the instructions for the post-interview meeting. Every interviewer shares their scores before any discussion starts, a rule meant to prevent anchoring. Debrief time then goes to the competencies where the scores diverged. Any disqualifying signals are identified separately from the overall score.

**A caution.** The plugin states that it assists with small business workflows but does not provide HR or legal advice, and that the user, and a qualified professional where appropriate, should review its outputs before use.